# Briefing: assertion and candor in demand-draft letters

**Subject.** This briefing covers how the demand-draft skill, part of the litigation-legal plugin in anthropics/claude-for-legal, balances making a claim with admitting its weak points.

**The letter is an assertion.** Because the sender of a demand is making a claim, the skill reads `## Side` in the user's practice profile. Plaintiff/claimant is its default posture. For users whose default is defense/respondent, a draft may be a counter-demand, a demand for contribution or a demand in an unrelated matter, so Claude is told to confirm the posture before drafting. Users marked both/varies are asked for each draft, as the tone and the default signer may change.

**Weak points go to the sender.** Ambiguous contract language, authority that cuts the other way and a damages theory that is a stretch all count as weak arguments. Claude is instructed not to present them as solid and to flag them in this form:

> "The [claim / theory] here is weak because [authority / fact]. Options: (a) press it and frame as `[alternative framing]`, (b) drop it and rely on [stronger claim], (c) keep it as a hook but hedge the language. `[review — strategic call]`."

The `[review — strategic call]` tag marks the choice among the three options as a strategic call for review.

**Rationale.** According to the skill, an over-asserting demand letter draws a response that catalogs every overreach, shifts leverage and burns the next round. It holds that the strongest demand letter is the one that concedes what is weak so the counterparty can't.